`aws_s3_bucket_policy.retention` holds the five-statement policy of a customer-held Amazon S3 bucket for Enterprise Frontier Safeguards (EFS) on Claude Platform. `NobodyHardDeletesSlabVersions`, `OnlyThisStacksAnthropicRoles`, `NoAnthropicRoleUnderAPath` and `RequireTls` are denies with principal `*`. `S3DeliversInventoryReports` is the single allow. The TLS statement refuses every S3 action on the bucket and its objects when `aws:SecureTransport` is `false`:

```hcl
{
  Sid       = "RequireTls"
  Effect    = "Deny"
  Principal = "*"
  Action    = "s3:*"
  Resource  = [local.bucket_arn, "${local.bucket_arn}/*"]
  Condition = {
    Bool = { "aws:SecureTransport" = "false" }
  }
}
```

The policy should not be edited after the apply.